**Q: I assumed a schema mismatch always shows up as a 200 with a special stop reason. Are there cases where it doesn't?**

Yes, there are two. On Claude Opus 5.6 and Claude Sonnet 5.6, structured output that never matches the schema normally produces a 200 with `stop_reason: "schema_enforcement_failed"`. Amazon Bedrock returns a 400 instead, or an `error` event if you are streaming. And on a message thread, a stream that has already sent part of the tool call ends with that same `error` event.

Neither case means your request was malformed: it is valid. Discard whatever output arrived, run no tool call from it, and send the failure down the same code path as the stop reason. A resend can succeed (as a new thread, on a message thread), though server tools can run again.